# A conversation about an agent on a self-hosted Claude Managed Agents server

A developer and the server's operator discuss a new agent that uses `web_search` and `web_fetch`, the tools for searching the web and reading pages.

**Developer:** Web tools are on for the server. Who decides which sites my agent reads?

**Operator:** Your agent's own web search and web fetch restrictions do, just as they would on the hosted service. I've also set `web_tools.allowed_domains`, which limits every agent here.

**Developer:** That may explain my problem. I listed a forum's domain in the agent and couldn't save it.

**Operator:** That domain isn't one I allow. The server refuses to save any agent that conflicts with the server-wide limits.

**Developer:** My older agent lists the same forum, and it was saved before you added the limit.

**Operator:** Then it conflicts now. Update it before you start sessions with it.

**Developer:** I also put our style guide's URL in the system prompt. It's on an allowed domain, yet the agent doesn't fetch it.

**Operator:** A system prompt isn't an accepted origin for a fetch, and neither is a file or an MCP tool result. Fetchable URLs come from user messages, custom tool results, search results and fetched pages. Send the link in a user message.

**Developer:** Can I have a say before it searches or opens a page?

**Operator:** Yes. Claude Managed Agents permission policies can require approval before an agent searches or fetches.